**If uploading a plugin gets me a `409` or `404`, I can be certain nothing landed, can't I?**

Nearly, but the Plugins API treats both as "almost never stored", so each deserves a check.

With `409` and the error code `plugin_name_taken`, first find out whether your own earlier attempt created the plugin. If the response includes `details.plugin_id`, get that plugin. Continue with it if its `created_by` is an `api_actor` with your key's `api_key_id` and its `created_at` is not earlier than your first attempt, allowing for clock differences. Other `409` responses are handled by the failure guidance for the endpoint you called.

With `404`, verify the IDs you sent and consider the other causes of a `404`. If none fits, handle it like a `5xx` and find out whether the upload was stored.